**`sessions.archive` and `environments.archive` in Python**

`client.beta.sessions.archive` and `client.beta.environments.archive` are the Python SDK calls that the Claude Cookbook MongoDB Atlas fraud-review example uses to clean up after a Claude Managed Agents run. The first takes the session's ID and the second takes the environment's ID. Once both are archived, the example closes its MongoDB connection, held in the variable `mongo`.

```python
client.beta.sessions.archive(session.id)
client.beta.environments.archive(environment.id)
mongo.close()
```